Two different `cloud_recording` scopes govern the recording tools of the Zoom MCP server, so a token that permits one tool may still fail on the other. As documented in the Zoom plugin for Claude (anthropics/knowledge-work-plugins), the server demands `cloud_recording:read:list_user_recordings` before it runs the listing tool, `recordings_list`. It demands `cloud_recording:read:content` before it runs the retrieval tool, `get_recording_resource`.